# Code review: logging prompt size when prompt caching is on

**Change under review** (Anthropic Python SDK, Claude API, a chat that marks its system prompt and newest user message with `cache_control`):

```python
prompt_tokens = response.usage.input_tokens
cache_read = getattr(response.usage, "cache_read_input_tokens", 0)
if cache_read == 0:
    print("Caching failed")
```

**Comment 1: `input_tokens` is not the prompt size.** With prompt caching, this field leaves out tokens written to or read from the cache. In the Claude Cookbook multi-turn example (August 14, 2024, claude-sonnet-4-5), it showed 3 on all four turns although the prompt held a whole novel. The other 187,000 or so tokens appeared under `cache_creation_input_tokens` (the cache write) or `cache_read_input_tokens` (the cache read). Please log all three:

```python
fresh = response.usage.input_tokens
cache_write = getattr(response.usage, "cache_creation_input_tokens", 0)
cache_read = getattr(response.usage, "cache_read_input_tokens", 0)
print(fresh, cache_write, cache_read)
```

**Comment 2: a zero read on the first request is normal.** The initial call with `cache_control` creates the cache, and only subsequent calls read it. Turn 1 of that example had a read of 0, a write of 187,360 and 0.0% of its input prompt cached. The proposed warning would fire on that healthy request.

**Comment 3: a better check compares neighboring turns.** When the marker advances to the latest user message every time, the read on one turn equals the prior turn's read plus the prior turn's write. Turn 2 read the full 187,360 tokens from turn 1 and added 36, so turn 3 read 187,396. Turn 3 added 258, and turn 4 read 187,654.